Exiting early is the one loop-level move that keeps a tool function from running on the Python SDK's beta tool runner for the Claude API. A `break` prevents execution, yet it leaves Claude's call pending, which is why `runner.close()` belongs just before it. Supplying the assistant message and your own `tool_result` blocks, the take-over that can work in TypeScript, Java, PHP and Ruby, has no blocking effect here. Python's version is the call below, and the function still runs after it:

```python
runner.append_messages(message, tool_results)
```